Roughly 195k words separate two estimates of what 1M tokens can hold on Claude models: about 750k words versus about 555k words. The larger number describes older models. The smaller one, which also equals about 2.5M Unicode characters, describes the current tokenizer. For 200k tokens, the rule of thumb is roughly 150k words. The model that introduced the current tokenizer, and so marks the change, is Claude Opus 4.7.